**Copy resource name in the Google Cloud console**

**Copy resource name** is an item in a key's **Actions** menu on the key ring details page of the Google Cloud console. It copies the Cloud KMS key's full resource name. That string is required by the person who adds the key in Claude as a customer-managed encryption key (CMEK), and it has this shape:

```text
projects/<your-project-id>/locations/<region>/keyRings/<your-keyring-name>/cryptoKeys/<your-key-name>
```